The Chamelio connector on the Claude marketplace has 17 tools in total. Its tools for workflows, tasks and users in Chamelio, a platform for in-house legal teams, include the following seven:

```
list_workflows
get_workflow_schema
initiate_workflow
list_tasks
get_task
list_users
get_current_user
```

The other tools in the connector concern documents, search and the Chamelio agent.